Whether Anthropic trains its models on what a business submits to Claude is a question with a default answer of no for four offerings: Team plans, Enterprise plans, the Claude Platform, and the API. Customer content from these is kept out of model training by default. The commitment is contractual, and the place where it is made is Anthropic's commercial terms.